Jonas is writing a compatibility report for his engineering team. For each model they use, he wants one column saying whether it can reason before answering and further columns for each way that behaviour can be configured.

The beta Models API of the Claude platform supplies this in `BetaThinkingCapability`. The object has a `supported` boolean for thinking overall and a `types` field, of type `BetaThinkingTypes`, with entries for four thinking types: `adaptive`, `between_tools`, `disabled` and `enabled`. Each entry holds its own `supported` boolean. With example values:

```json
{
  "supported": true,
  "types": {
    "adaptive": { "supported": true },
    "between_tools": { "supported": true },
    "disabled": { "supported": true },
    "enabled": { "supported": false }
  }
}
```

Jonas fills his first column from the top-level `supported` and the other four from the entries under `types`.